A tech lead, Anneke, tries to block a model version by editing her repository's project settings. Claude Code prints a warning and the model remains selectable. After IT moves the rule to the company policy, one colleague on an old install can still pick the model.

She has hit both conditions on Claude Code's version-blocking keys, `deniedModels` (a list of models to block) and `availableModelsMatch` (which, set to `"exact"`, limits each `availableModels` ID to the version it names). First, they must be set in managed settings. Claude Code ignores them anywhere else, with a warning, which is what happened in her project file. Second, they require Claude Code v2.1.283 or later, and earlier versions ignore both keys. For the old install, IT should also set `requiredMinimumVersion`, which keeps those earlier versions from starting.